**Q: Our repo sets `CLAUDE_CODE_DISABLE_NONESSENTIAL_TRAFFIC`. I assumed it works fully in Claude Code cloud sessions too. Does it?**

In Anthropic-hosted cloud sessions its effect is capped. Claude Code 2.1.327, released November 17, 2026, changed those sessions to ignore more of a repository's flag and plugin delivery settings. As part of that change, a repository's `CLAUDE_CODE_DISABLE_NONESSENTIAL_TRAFFIC` now acts at most as `DISABLE_TELEMETRY`.

Two conditions define the case: the session is an Anthropic-hosted cloud session, and the variable comes from the repository's settings. When both hold, expect no more from it than `DISABLE_TELEMETRY` would give you.